# Decision guide: which compliance activity type answers the question?

`GET /v1/compliance/activities` in the Claude Compliance API accepts an `activity_types[]` filter, which cannot be combined with `exclude_activity_types[]`. Picking the right type starts from the question being asked.

**"Did someone change whether single sign-on (SSO) login is enforced?"** Choose `org_sso_toggled`. It records SSO being switched on or off for the organization. Read `enabled`: `true` means SSO login is enforced after the change, and `false` means it is not.

**"Was SSO seat tier assignment switched on or off?"** Choose `org_sso_seat_tier_assignment_toggled`. Its `enabled` boolean gives the state after the toggle. The state before it is in `previous_enabled`, which may be omitted or null.

**"Did the organization begin deleting its synchronized files?"** Choose `org_sync_deleting_synchronized_files_started`, which marks the start of the deletion.

**"Were the synchronized files deleted?"** Choose `org_sync_synchronized_files_deleted`. This is a separate type from the one for the start, so a filter that should cover both events has to list both.

**"Was an invitation to the organization accepted?"** Choose `org_user_invite_accepted`, which is recorded when an organization user invite is accepted.

A request for both SSO switches looks like this:

```
GET /v1/compliance/activities?activity_types[]=org_sso_toggled&activity_types[]=org_sso_seat_tier_assignment_toggled
```

When results of the two types are mixed, branch on `type` before interpreting `enabled`, since the field describes login enforcement in one activity and seat tier assignment in the other.